# Decision guide: what a reviewer asks of the tooling in terraform-provider-anthropic

REVIEW.md in `anthropics/terraform-provider-anthropic` links each review finding to CI's `breaking-changes` job. The job runs `tools/tfcompat`, which compares how providers built from the base and the head treat the same configurations and state. The questions below settle what follow-up work a reviewer requests.

**Is the change one of the two allowed cases?** Those cases are an error moved from apply to plan, and a break that comes with a state migration. Each is allowed only when the pull request shows that its conditions hold. Neither case calls for a new `tools/tfcompat` row.

**For a real break, did the `breaking-changes` job catch it?** The finding has to answer this either way. A yes is recorded in the finding. A no means the fix remains incomplete until `tools/tfcompat` also detects the break.

**The job missed it. Can the job see this class of break?** If so, the reviewer asks for the check to be added to `tools/tfcompat`, together with a row in its mutation table, `tfcompattest/toy_test.go`, showing that the class is now caught. That work may land in the same pull request or in a follow-up.

**Does the break happen while the provider is talking to the API?** The job is blind to that activity, which includes `Configure`, `Create`, `Read`, `Update`, `Delete` and `ImportState`. Where it cannot see the class at all for that reason, the reviewer requests a provider test in place of a `tools/tfcompat` check.